**Q: I told my manager that Claude Desktop has no list of approved extensions. Was I wrong?**

You were. Claude Desktop has a desktop extension allowlist, and it is something that can be enabled. The list concerns desktop extensions, a Claude Desktop feature that can be used to deploy enterprise-grade MCP servers (MCP is an open standard). For the steps, go to the Claude Help Center article "Enabling and using the desktop extension allowlist," which covers both turning the allowlist on and using it. It appears in the Desktop extensions group of the Claude Desktop collection.